Looping over every plugin collection in a shipping-container company's Claude Enterprise organization, a rollout script applies a new access default and stops with `403` partway through. It had reached a member's personal marketplace. The Plugins API's `POST /v1/organizations/plugin_marketplaces/{marketplace_id}` sets `default_installation_preference` only on organization-owned marketplaces, both `manual` ones and those synchronized from a repository. Listing with `owner_type` set to `organization` keeps personal ones out of the loop.

The script's confirmation step needs a fix as well, because it looks for one event per affected plugin. A change of default produces a single `marketplace_updated` event however many plugins inherit it. No per-plugin events are written, and each plugin's `updated_at` stays as it was. The call, which requires the `write:plugins` scope, returns the marketplace, so the script can confirm success from `default_installation_preference` in that response.